`controls` is the array from which a client computes totals, because the Compliance API's Security posture response has no score and no counts, overall or per group. This Python code counts a parsed response body as the Security posture page's summary line does:

```python
controls = response["controls"]
passed = sum(c["rating"] == "passed" for c in controls)
total = sum(
    c["rating"] in ("passed", "failed", "not_attested")
    and c["status"] != "attestation_not_enabled"
    for c in controls
)
```

Entries rated `descriptive` fall in neither number.